When callbacks fail to fire in an application built on the Zoom Video SDK for Windows, the cause is the same in 99% of cases, according to the video-sdk/windows skill in the partner-built Zoom plugin (anthropics/knowledge-work-plugins repository). The application lacks a Windows message loop. The skill ranks this as its most common issue, and its list of documents for runtime errors puts the Windows Message Loop guide first.